`traces` is an optional argument of `anthropic_beta_telemetry_destination`, the OpenTelemetry destination resource in the Anthropic Terraform provider. It holds the settings for the traces that the destination receives, in four optional arguments: `content_mode` (String), `enabled` (Boolean), `endpoint_url` (String) and `max_content_bytes` (Number). If `traces` is left out, every setting takes its default.

```terraform
resource "anthropic_beta_telemetry_destination" "example_beta_telemetry_destination" {
  endpoint_url = "https://gateway.example.com"
  workspaces   = { all = {} }
  traces       = { content_mode = "metadata_only", enabled = true }
}
```